**When a Claude Desktop SSH host rejects its time limit file**

A value of `0`, a fraction, an empty file, a non-root owner, or a location on a network share all make `/etc/claude-desktop-ssh/settings.json` invalid on a Linux host. Remote servers then start no new Claude Code engines until root repairs the file, and each keeps the limit it already read, or only the 30-day one if it read none. For devices on Claude Desktop 6.6395.0 or later, the sign that the file needs fixing is a `remote-server.log` line containing `can't be used`.